A used-book seller plans to let an agent list several thousand titles on a marketplace over a weekend. He has set the tools so that the server evaluates each call, and asks whether anything else needs configuring before he leaves.

That setting is the `auto` permission policy in Claude Managed Agents (beta), and it should be paired with four other controls:

1. Limited networking. Set the environment's `networking.type` to `limited`, with only the hosts the agent needs in `allowed_hosts`.
2. A key with narrow permissions. The agent can do anything the marketplace key allows, so grant only what listing requires.
3. A budget. Its amount is in cents, so "500" is $5.
4. An alert on idle sessions. `auto` can pause a call for approval, and a paused session waits indefinitely.

If a person must review a tool's calls before they run, that tool needs `always_ask` instead.